**If I archive an agent while sessions are mid-task, do they get killed?**

They keep going. In Claude Managed Agents (beta), archiving an agent leaves existing sessions running. What stops is new work: once the agent is archived, new sessions cannot reference it. The agent also becomes read-only, so the API rejects any further updates to its configuration.

Before you archive, keep in mind that the operation cannot be undone. It is not a pause that you can lift later. If some part of your application still starts sessions with that agent's ID, point it to a different agent first, because those new sessions will no longer be able to use the archived one.